`https://auth.claude.com/oauth/authorize` is where the browser goes once a pushed authorization request has succeeded in Sign in with Claude (beta). Respond to the user's click on your sign-in button with a 302 to that URL, adding only `client_id` and `request_uri` as query parameters. In this Python code, `AUTH` is `"https://auth.claude.com"` and `par` holds the returned `request_uri`.

```python
from urllib.parse import urlencode

def authorize_url(par: dict) -> str:
    query = urlencode({"client_id": CLIENT_ID, "request_uri": par["request_uri"]})
    return f"{AUTH}/oauth/authorize?{query}"
```